Talking to an agent in a Claude Managed Agents session is done with events: the user's text is wrapped in a `text` block, the block goes into the `content` of a `user.message` event, and the event is posted to the session. Ruby already has `Kernel#send`, so the SDK avoids that name, and the method to call is `send_` on `client.beta.sessions.events`. Open the event stream first, because it delivers only later events.

```ruby
message = {
  type: "user.message",
  content: [{type: "text", text: "Review the auth module"}]
}
client.beta.sessions.events.send_(session.id, events: [message])
```